Complex reasoning, planning and decision-making were the three capabilities that Factory required of an AI model before it could build Droids, its autonomous systems for software development tasks. The company's search, as recounted in a case study published by Anthropic, ended with the Claude 3 model family, which Factory adopted to power those systems.